Marta wants a report of permission wait time per tool in Claude Code. Her query walks from each waiting span up to its parent span just to learn the tool's name, which is slow in her backend.

From Claude Code v2.1.346, the child spans in Claude Code's OpenTelemetry traces (beta) repeat the parent's identifying attributes. The `claude_code.tool.blocked_on_user` span, which covers the wait for a permission decision, carries `tool_name`, `tool_name_safe`, `tool_use_id` and `gen_ai.tool.call.id` with the same values as its parent `claude_code.tool` span. The `claude_code.tool.execution` span, which covers running the tool body, gains the parent's `tool_name` and `tool_name_safe` from that version. Marta can group either child span's `duration_ms` by `tool_name` directly. For traces from versions before v2.1.346, she still needs the lookup on the parent span.